`zsh: permission denied: /Users/you/.zshrc` and `bash: /home/you/.bashrc: Permission denied` are permission errors that can come up when setting up Claude Code. Each names a shell config file, and making that file writable fixes it. `EACCES: permission denied` during install points somewhere else: it is resolved by fixing the permissions of the install directory.